Oskar, who builds internal dashboards, widens the Claude Code session picker with `Ctrl+A` to list every project on his machine. He selects a conversation from an unrelated scraping tool, and it doesn't open. Yesterday the same move worked for a conversation from another branch of his dashboard code.

The result depends on where the session lives. One from another worktree of the same repository resumes in place, or in the current directory when that worktree no longer exists. For a session from an unrelated project, Claude Code copies a `cd` and resume command to the clipboard instead, so Oskar pastes that command into his shell and runs it. If the scraping tool's directory no longer existed, Claude Code would resume the session in his current directory rather than copy a `cd` command that would fail.